The developer of a sports-trivia app has decided that model inference should run only in the US. She sees `locations/global` in the address her client builds and plans to swap in a US value.

On Claude Models on Google Cloud (Anthropic managed), that setting is the wrong control. The location, read from `ANTHROPIC_GOOGLE_CLOUD_LOCATION`, defaults to `global` and should be left there. It is separate from where inference runs. US-only inference is requested by setting `inference_geo: "us"` on each request. A Messages API body for Claude Sonnet 5.6 looks like this:

```json
{
  "model": "claude-sonnet-5-6",
  "max_tokens": 1024,
  "inference_geo": "us",
  "messages": [{"role": "user", "content": "Write a baseball trivia question."}]
}
```

Because the field is set per request, every call that needs US-only inference has to include it, while the location variable can stay unset.